Out of habit, a developer adding web actions to a bike-shop parts finder starts typing a label for the new tool entry and stalls: should it be called "browser", or something else?

No label is needed. The browser use tool on Claude Platform is declared with one entry in the `tools` array of a Messages API request. That entry has the type `browser_toolset_20260801` and no `name`. With the Python SDK and claude-opus-5-6:

```python
client = anthropic.Anthropic()

response = client.messages.create(
    model="claude-opus-5-6",
    max_tokens=2048,
    tools=[{"type": "browser_toolset_20260801"}],
    messages=[
        {
            "role": "user",
            "content": "Open example.com and look up brake pads in the catalog.",
        }
    ],
)
```

Names show up on the response side instead: each `tool_use` block identifies one member tool of the toolset, such as `navigate`, in its `name` field. The parts finder runs those calls in its own browser.